**Our group used NVIDIA BioNeMo NIM through the old Claude Science desktop app. I figured the move page would bring that connection along with everything else. Is that right?**

That assumption doesn't hold for this one. BioNeMo NIM connections from the Claude Science desktop app, which has closed, don't come over to Claude. Its alternative is a new plugin for NVIDIA BioNeMo NIM, available in the Claude Directory at this address:

https://claude.ai/directory/plugins/ccda11ff-a89f-4ea5-978a-c4d053db6028@anthropic-plugin-directory

Now that Claude Science has moved into Claude, plan on that plugin for BioNeMo NIM and don't count on the old connection showing up.